The owner of a small dental practice wants appointment reminders to reach patients on their phones. Some patients read ordinary text messages, others mostly use WhatsApp, and she wonders whether one tool in the Claude marketplace covers more than one of these channels.

The Sent plugin does. It is listed in the Claude marketplace at claude.com/marketplace/plugins/sent, and its listing opens with this sentence: "Send and manage SMS, WhatsApp, and RCS messages with Sent." SMS is the ordinary text message, and WhatsApp and RCS are the two other channels named.

For the practice, two of the three channels match what patients use: SMS for those who read texts and WhatsApp for the rest. The listing describes both sending messages and managing them, with Sent as the messaging provider. To look it up, she opens claude.com/marketplace/plugins/sent.